`crm-manage` is a skill in the Windsor.ai for CRM plugin, listed in the Claude marketplace, that makes confirmed changes to customer relationship management (CRM) data through Windsor.ai. Its description names four CRMs: HubSpot, Salesforce, Pipedrive and GoHighLevel. For HubSpot, the examples it gives include creating and updating contacts, companies, deals, tasks and notes, as well as associating records.